**Unsetting `ANTHROPIC_*` variables before a Docker Compose upgrade**

`ANTHROPIC_BASE_URL`, `ANTHROPIC_API_KEY`, and `ANTHROPIC_AUTH_TOKEN` should be cleared from the terminal where you run Compose commands for a self-hosted Claude Managed Agents upgrade:

```bash
unset ANTHROPIC_BASE_URL ANTHROPIC_API_KEY ANTHROPIC_AUTH_TOKEN
```

If they remain set, Docker Compose passes their values on to the server, and the server uses them for its model calls. Run the command while setting up the terminal, before preparing the new release's files.